# Code review: moving a calendar tool to `@beta_tool` (Anthropic Python SDK)

The change under review ports a Claude agent on `claude-opus-5-6` from a hand-written loop to the tool runner, the beta SDK feature reached through `client.beta.messages.tool_runner()`. One of the submitted functions was:

```python
def list_calendar_events(date):
    return {"events": [{"title": "Existing meeting", "start": "14:00", "end": "15:00"}]}
```

**Comment 1: decorate it and delete the schema dictionary.** Import the helper with `from anthropic import beta_tool`. Once the function has `@beta_tool`, the SDK builds the input schema from its signature, so the old handwritten `input_schema` object can go.

**Comment 2: follow the idiomatic form.** Add type hints, a docstring with a one-line summary plus an `Args:` section, and a string return value. For tools with optional inputs, write them like `attendees: list[str] | None = None`.

```python
import json

from anthropic import beta_tool


@beta_tool
def list_calendar_events(date: str) -> str:
    """List all calendar events on a given date.

    Args:
        date: Date in YYYY-MM-DD format.
    """
    return json.dumps(
        {"events": [{"title": "Existing meeting", "start": "14:00", "end": "15:00"}]}
    )
```

**Comment 3: pass the function and finish the run.** The `tools` list takes the decorated function object. Chain `.until_done()` to get the final message, with `client` and `messages` defined as before:

```python
final_message = client.beta.messages.tool_runner(
    model="claude-opus-5-6",
    max_tokens=1024,
    tools=[list_calendar_events],
    messages=messages,
).until_done()

for block in final_message.content:
    if block.type == "text":
        print(block.text)
```

**Comment 4: expected size of the diff.** For a two-tool calendar agent, this kind of port yields the same output from about half the lines. The `while` loop disappears, and the schema lives with the implementation.